**Q: How do I pass named values into a BigQuery query over REST? I've done scalars elsewhere, but I also need lists and structs.**

Set `parameterMode` to `NAMED` and list the values in `queryParameters`. The bigquery-api skill in Anthropic's claude-tag-plugins repository gives this form for a parameter in a BigQuery query job configuration:

```json
"parameterMode": "NAMED",
"queryParameters": [
  {"name": "x", "parameterType": {"type": "INT64"}, "parameterValue": {"value": "42"}}
]
```

Each entry has a `name`, a `parameterType` and a `parameterValue`. Array parameters use `parameterType.arrayType` together with `parameterValue.arrayValues`. Struct parameters use `parameterType.structTypes` together with `parameterValue.structValues`.